**I have a `runner` variable. Now what?**

*Beginner question. `client.Beta.Messages.NewToolRunnerStreaming` gave me a runner in Go, and I can't figure out the rest. I'd like to print Claude's words and keep the final message.*

Range over `runner.AllStreaming(ctx)`, then range again over what it yields. This is the whole pattern for the beta streaming tool runner in the Claude API Go SDK:

```go
for events, err := range runner.AllStreaming(ctx) {
    if err != nil {
        log.Fatal(err)
    }
    for event, err := range events {
        if err != nil {
            log.Fatal(err)
        }
        fmt.Print(event.Delta.Text)
    }
}
message := runner.LastMessage()
```

Each loop delivers its own `err`, so check both. `event.Delta.Text` is empty unless the event is a text delta, meaning a chunk of text. After the loops end, `runner.LastMessage()` supplies the message you want to keep.